**SOC 2 for Anthropic's commercial products: Type I or Type II?**

*Question:* I've done plenty of vendor assessments, and "we have SOC 2" tells me little until I know the type. For Claude for Work and the Anthropic API, does Anthropic have Type I only, or Type II as well?

*Answer:* Both types. Anthropic maintains SOC 2 Type I & Type II for its commercial products, such as Claude for Work and the Anthropic API. SOC 2 is one of four compliance credentials listed for those products, alongside ISO 27001:2022, ISO/IEC 42001:2023 and a HIPAA-ready configuration (BAA available).

If you want paperwork to go with your assessment, copies of Anthropic's compliance documentation are requested through the Anthropic Trust Portal.